A coffee roaster's naming tool has several agents rate candidate blend names, each saving notes to disk. The developer assumed every rater worked in a sealed box, until one rater's notes quoted another's phrase about "too much smoke."

The raters are threads of a dynamic workflow run in Claude Managed Agents (beta). A thread has its own conversation history and context, but all of a run's threads share the session's container and files. Notes one rater saves are within reach of the others, so separate contexts alone do not make separate opinions.

Independence comes from the prompts. The developer reads the workflow and checks whether each rater's prompt keeps it away from the other raters' files. If that rule is missing, it goes into the main agent's system prompt with the words "state this to every agent word for word," applied through `agents.update()` and tested in a new session.